# Ambiguous values in plugin version data

Some values returned by the Plugins API, which Claude Enterprise organizations use to inventory their plugins, look more reassuring than they are. Four of them deserve a cautious reading.

**An empty `components` list.** The list leaves out monitors, LSP servers, workflows, and app settings. The `reach` field, a one-word summary of how far a version extends on members' machines and beyond, takes all declarations into account. A version with no listed components may therefore be `privileged`, or `remote` if another declaration makes it so.

**`reach: null`.** The value means unclassified, and it must not be filed under `contained`. It has two causes. The version may have been stored before components were recorded, or the server may have been unable to read a skill's `SKILL.md` or a command file. An unreadable file does not always produce `null`. A version that declares an MCP server or a CLI is still `remote`. Any other version with an unreadable file is `null` or `privileged`, and under today's rules it is never `contained`.

**A low `reach` on an old version.** The server normally computes the value once, at storage time, using the rules in force then. An older version's value can understate what that version reaches.

**`warn` in `content_scan`.** In claude.ai, a version that failed its content scan can be allowed by an organization owner, or by a member whose custom role can manage **Libraries**. The API can then show that scan as `completed` with `warn` and carry over the failed scan's `reason`. Since the response holds no marker of the allowance, each `warn` is either a real warning or a failure that someone permitted.